**Q: Which Claude model should grade my eval outputs? I figured I'd reuse whichever one my app runs on.**

Avoid that: the exact model under test should not serve as its own judge. The judge is the model call that grades your app's outputs, and the same choices apply whether it scores one output against a rubric (pointwise) or picks between two (pairwise):

- `claude-haiku-5-5` is cheap and fast enough to run on every PR.
- `claude-sonnet-5-6` is a balanced middle option.
- `claude-opus-5-6` is worth its cost when the quality criteria are nuanced enough that a weaker judge would miss the point.

If your app runs on `claude-sonnet-5-6`, for instance, pick one of the other two as the judge.